**Q: Before calling `messages.parse`, should I build an instance like `APIResponse(...)` to hand over as the schema?**

No instance is needed. In the Anthropic Python SDK, `client.messages.parse` receives the schema for structured outputs through its `output_format` parameter, and the value is the Pydantic model class itself, written without parentheses. Structured outputs are the feature that makes Claude's response follow a JSON schema sent with the request.

```python
from pydantic import BaseModel

client = Anthropic()


class APIResponse(BaseModel):
    status: str


response = client.messages.parse(
    model="claude-opus-5-6",
    max_tokens=1024,
    output_format=APIResponse,
    messages=[{"role": "user", "content": "Write an API response: the upload finished."}],
)
```

Here `output_format=APIResponse` names the class, and the answer from `claude-opus-5-6` is available afterward as `response.parsed_output`.